KPIs, weighted ratios, CASE groups and null-aware comparisons can be expressed as calculated fields in a Google Data Studio report. Writing such fields and validating them is the job of one skill in Data Studio Skills - Automations.app, a plugin found in the Claude marketplace. The skill's identifier is `data-studio-calculated-fields`.